For a weekend prototype, an indie game developer wants the smallest reasonable coding helper to tidy his level-loading scripts. The job involves his own files and has no need for the web.

A minimal agent in Claude Managed Agents takes a name, a model and a tools list. In the TypeScript SDK:

```typescript
const agent = await client.beta.agents.create(
  {
    name: "Coding Assistant",
    model: "claude-opus-5-6",
    tools: [
      {
        type: "agent_toolset_20260401",
        default_config: { enabled: true, permission_policy: { type: "auto" } },
        configs: [
          { name: "web_fetch", enabled: false },
          { name: "web_search", enabled: false },
        ],
      },
    ],
  },
);
```

The single `agent_toolset_20260401` entry enables the agent toolset by default and switches off both web tools by name. Its `auto` permission policy means a tool call can pause for his approval, which his event loop answers. The agent is reusable and versioned, so he stores `agent.id` for later sessions.